**The `secrets` array in the Claude apps gateway ECS task definition**

The `secrets` array of the `gateway` container injects three AWS Secrets Manager secrets as environment variables when Claude apps gateway, the private endpoint for Claude Code sessions, runs on ECS Fargate in the worked AWS example. Each entry's `name` is the variable, and its `valueFrom` is the secret's ARN:

```json
"secrets": [
  { "name": "GATEWAY_JWT_SECRET",   "valueFrom": "<gateway-jwt-secret ARN>" },
  { "name": "OIDC_CLIENT_SECRET",   "valueFrom": "<gateway-oidc-client-secret ARN>" },
  { "name": "GATEWAY_POSTGRES_URL", "valueFrom": "<gateway-postgres-url ARN>" }
]
```

The three values are the JWT signing key, the OpenID Connect (OIDC) client secret and the Postgres URL.